SpotDraft is a plugin listed in the Claude marketplace. It connects Claude to a user's SpotDraft workspace, and the listing sums up its purpose as "Search, review, and manage contracts from your SpotDraft workspace, right inside Claude." Once it is added to Claude, a user can work with the contracts held in SpotDraft from within Claude.